**Q: I told Claude Code to remember "always push after you commit", but for a while it kept asking permission anyway. Is remembering a standing go-ahead supposed to work?**

It is. Claude Code 2.1.345, dated December 10, 2026, changed auto memory, the feature through which Claude keeps things you ask it to remember, so that Claude can again act on a remembered go-ahead without asking each time. The release notes used your exact case, "always push after you commit", as their example. If Claude still checks with you every time, run `claude --version` and see whether your install is older than 2.1.345, since the restored behavior arrived in that version.